**Q: I configured support contacts for Claude Enterprise in the first week of June 2026, saw a "pending" notice, and routing didn't change. Had I set it up wrong?**

That was the expected behavior for those dates. The Support contacts setting, which controls who can reach Anthropic's human support team, was scheduled to become available in organization settings on June 1, 2026, a week before it took effect. Settings configured between June 1 and June 8, 2026 didn't affect support routing during that window, and organization settings were to show a notice that changes were pending until the feature took effect. The effective date set for all Enterprise plan organizations was June 8, 2026.